Two levels of nesting matter when a system prompt is cached by hand on the Claude API, and each has its own `type`. The outer level is a block in the `system` array, whose `type` is `"text"` and which also holds the prompt in `text`. The inner level has `type: "ephemeral"` and, if an explicit lifetime is wanted, `ttl` beside it. That inner object is the value of the block's `cache_control` property.

```typescript
const system = [
  {
    type: "text",                  // block level
    text: "You know this recipe collection...",
    cache_control: {
      type: "ephemeral",           // cache_control level
      ttl: "1h",
    },
  },
];
```